Dana is preparing a training session for junior on-call engineers and wants a short example of how a team might record a past outage. Anthropic's cwc-workshops GitHub repository has one. Its "Ship Your First Managed Agent" workshop, a sample that is not maintained, builds an on-call agent team on Claude Managed Agents for a fictional e-commerce stack. The `memory-seed/incidents` folder there holds sample write-ups of past incidents.

She opens this file:

```
ship-your-first-managed-agent/memory-seed/incidents/2026-03-03-INC-2190-inventory-cold-cache.md
```

It describes the made-up INC-2190, titled "inventory p99 latency (2026-03-03)", where p99 means 99th-percentile response time. The write-up has four labelled parts: "Root cause" (a Redis restart emptied a cache), "How we spotted it" (changes in the log lines), "Fix" (the cache refilled on its own in about six minutes) and "Lesson". Dana can show the layout as it stands, telling her trainees that the incident and the company are fictional.